A paraplanner spends most of her day in spreadsheets. She needs to refresh the assumptions in a retirement plan workbook and dreads breaking its formulas. A colleague at another firm does similar work in Google's apps.

Anthropic's Claude for Financial Advisors page describes a product for each. With Claude for Microsoft 365, she can use Claude inside Excel to pull custodian and portfolio data into a review, update plan assumptions without breaking formulas, and build proposal or cash-flow models from scratch. Claude also supports a firm in PowerPoint, Word and Outlook.

Her colleague would use Claude for Google Workspace. It is accessed through a side bar in Google Docs, Sheets and Slides, where it can bring in account history, live numbers and data directly from the firm's sources.